**Q: Architecture review tomorrow. They'll ask about release status, eligibility and the header for the Claude Tag API. Short version?**

The Claude Tag API is in beta, and only Claude Enterprise organizations can use it. Its beta header is `experimental-claude-tag-2026-10-21`.

If the reviewers also ask how it surfaces in code, Anthropic's Python SDK has two Slack resources for it under the beta namespace. Channels are at `client.beta.organization.claude_tag.slack_channels`, and workspaces are at `client.beta.organization.claude_tag.slack_workspaces`. A workspace read, for instance, looks like this in Python:

```python
client = anthropic.Anthropic()

workspace = client.beta.organization.claude_tag.slack_workspaces.retrieve(
    "slws_011CZkZnWa7xPc3uJfZe5LgT"
)
```

The `slws_` value is the Claude Tag API's own ID for a workspace that has been set up.